**Our Claude Code plugin marketplace lives in a Git repo with big LFS files that the plugins don't need. Can I stop them being pulled down?**

Yes. Claude Code 2.1.153 added an option called `skipLfs` for plugin marketplace sources of the `github` and `git` kinds. It tells Claude Code to skip Git LFS downloads, and it covers both the moment the marketplace is cloned and later updates. If your marketplace is defined as a `github` or `git` source, `skipLfs` is the option to use on it.